**Q: I'm a designer and I'm told I give good design reviews. So why do I struggle when I hand the same notes to an AI tool? Shouldn't good feedback just be good feedback?**

The notes and the instructions are two separate things. Claude Academy's course "AI Fluency for Builders" teaches that a good critique, the kind you would give a colleague, and an actionable description that AI can execute are different artifacts. Builders need to learn to translate between them.

As an illustration, a critique might say that a screen buries the important part. The executable version names which information matters most and says that it must be the first thing users see. Lesson 7 of the course, "Discernment for user experience", covers how to close this gap.